Sofia has the approval screen working for one-click linking of her invoicing product to Claude, but she can't see how Claude learns where to send the customer's issuer URL afterward. Her token endpoint also hands out refresh tokens by habit.

In express admin setup for Enterprise Managed Auth (Claude Team and Enterprise plans), the token response tells Claude the address through one extra field, `ema_setup_endpoint`. Its value is an `https` URL on the same origin as her issuer, token endpoint, or MCP server. The response must contain no refresh token.

```json
{
  "access_token": "setup-access-token",
  "token_type": "Bearer",
  "expires_in": 300,
  "scope": "ema_issuer:manage",
  "ema_setup_endpoint": "https://auth.example.com/ema/trusted-issuer"
}
```

Claude uses the access token once, to send the issuer to that endpoint, and doesn't store it.